GitKraken's plugin for Claude changes what Claude relies on when a user asks about their work. According to its listing in the Claude plugin marketplace, Claude can answer from what is actually recorded in the user's Git history and issue trackers. The listing contrasts this with the alternative, in which Claude guesses from the file that is currently open.